**Two ways to write `agent:` in `client.beta.sessions.create`**

`client.beta.sessions.create` in the Ruby SDK accepts a reference to an existing Claude Managed Agents agent in a short form or a typed hash form. The short form is the agent's ID alone. The typed hash has three keys: `type`, set to `"agent"`, plus `id` and `version`.

```ruby
# ID only
client.beta.sessions.create(agent: agent.id, environment_id: environment.id)

# Typed hash
client.beta.sessions.create(
  agent: {type: "agent", id: agent.id, version: agent.version},
  environment_id: environment.id
)
```